Who uses your Azure deployment decides who performs the link. When your product serves Claude to your own customers on Claude in Microsoft Foundry, leave the subscription unlinked in Anthropic's Verification Portal and don't follow the portal's standard steps for it. The link in that situation is made to your Foundry organization, and your Anthropic account team is the party that makes it.